**I'm new to all this and learn best by watching a real example. Is there something showing how a teacher actually uses Claude day to day?**

Try "Claude for Teachers in action," a tutorial under "Start here" in Claude Academy's Claude for K-12 collection. It follows an elementary school teacher as she works with Claude for Teachers. She uses it for two connected tasks: reflecting on the lesson she taught that day and planning the one for tomorrow. The routine runs on a schedule that she sets herself. The two AI Fluency items listed beside it are courses, while this one is a tutorial that shows a teacher's daily workflow.